A session in self-hosted Claude Managed Agents can go unreviewed for risk because it's more than 28 days old or because it's very large, in which case the check passes over it. Cost is bounded too, with a daily spend ceiling of $2,000 USD measured at list prices. Session age, session size and spend are the three limits of risk detection.